Sales, support and marketing each insist that their request belongs in next quarter's release of a fitness app, and Hannah, the product owner, cannot fit everything.

The roadmap-update skill in Anthropic's Product Management plugin suggests MoSCoW for scoping a release or quarter, negotiating with stakeholders about what fits and forcing prioritization conversations. Each item goes into one of four categories. Must have items are non-negotiable commitments, and the roadmap is a failure without them. Should have items are important and expected, yet delivery is viable without them. Could have items are desirable but clearly lower priority and are included only if capacity allows. Won't have items are explicitly out of scope for this period.

Hannah writes down the last group too, since the skill says Won't have items are important to list for clarity.